A public GitHub MCP server's toolset became cheaper to carry, with accuracy unchanged, once Anthropic deferred it in a test on an earlier Claude model. Include a tool search tool in the request if you do the same, because the runs that deferred the toolset without one never called any of the server's tools. The deferral itself is configured on the Claude API's MCP connector:

```text
default_config: {defer_loading: true}
```